# Lecture notes: who puts the memory files on disk?

A memory store is a set of files that a Claude Managed Agents session can read and write. Two separate steps are involved in using one: declaring it, and materializing it, which means making its files appear in the sandbox.

**Declaring does not depend on the environment type.** Whether the environment is `cloud` or `self_hosted`, the store is listed when the session is created, and a session can list up to 8:

```python
resources=[
    {"type": "memory_store", "memory_store_id": store_id, "access": "read_only"}
]
```

**Materializing does.** In a cloud environment, Anthropic mounts the store as a live FUSE filesystem. In a self-hosted environment, the SDK worker downloads a working copy and keeps it synced.

**Consequence 1: the worker's implementation matters.** Only the Python, TypeScript and Go SDKs contain a worker that does this job, as `EnvironmentWorker` or its single-item method (`handle_item()`, `handleItem()`, `HandleItem()`). The `ant` CLI worker does not mount stores, and neither do the C#, Java, PHP, Ruby and Rust SDKs.

**Consequence 2: both dispatch patterns remain open, with one restriction.**

- `EnvironmentWorker.run()` polls for work and executes tools in one process. It is an SDK worker, so it can serve sessions that have stores.
- A thin orchestrator around the mid-level poller starts a new container for each `work` item. That container normally has two possible entrypoints, `ant beta:worker run` and `EnvironmentWorker(...).handle_item()`. Once the session attaches a store, `handle_item()` is required.

**Consequence 3: the platform matters.** Memory stores on self-hosted environments are not available on Claude Platform on AWS or on Claude Models on Google Cloud (Anthropic managed).

**Exercise.** A session declares two stores correctly, and its container starts with `ant beta:worker run`. What has to change? The entrypoint does; the `resources` list stays as written.